Mei writes interface copy for a bookkeeping product whose remote connector is Verified in the Claude directory. Her engineers are adding account sign-up through Claude, and she has to decide what the new button says. Some visitors are brand new, while others have an existing account to link.

For signing in with Claude, a beta option for connectors, the button on the authorization server can use any of six phrases:

* Sign in with Claude
* Sign up with Claude
* Continue with Claude
* Log in with Claude
* Link your Claude account
* Link your Claude identity

One list covers both places where the button can appear: the login page, where it is required, and the optional page for requests with `idp_hint=claude`, the parameter that Claude sends when someone chooses to sign in with Claude. Mei picks "Log in with Claude" for the login page and "Continue with Claude" for the other.